**My test suite needs npm dependencies. Since Claude Code on the web runs in a restricted sandbox, I figure Claude can't install them. Am I stuck?**

You aren't stuck. Tasks in Claude Code on the web (now called cloud sessions) do run in an isolated sandbox with network restrictions, but you can add custom network configuration to choose which domains Claude Code can connect to from that sandbox. Anthropic's own example matches your case: you can allow Claude to download npm packages over the internet so that it can run tests and validate changes.